**My project starts with `npm run dev`. How do I tell the Claude Desktop preview to launch it that way?**

Edit `.claude/launch.json`, the file that configures preview servers for the Code tab in Claude Desktop, and split the command into two fields. `runtimeExecutable` holds the program to run, here the package manager, and `runtimeArgs` holds its arguments as an array of strings:

```json
{
  "version": "0.0.1",
  "configurations": [
    {
      "name": "my-app",
      "runtimeExecutable": "npm",
      "runtimeArgs": ["run", "dev"],
      "port": 3000
    }
  ]
}
```

With this entry, Claude starts your dev server by running `npm run dev`. This pair of fields is the one to use whenever a package manager launches the server. The file lives at the root of the folder you selected when starting the session.